Two assistants power a chess-coaching site. One writes casual opening tips and needs no tuning. The other produces deep post-game analysis, and its developer wants to control how much effort the model applies. He assumed this called for a separate top-level setting.

On a Claude Managed Agents agent object, the required `model` field covers both cases. It takes a Claude model ID either as a bare string or as an object shaped `{id, speed?, effort?, inference_geo?}`, where a question mark means optional.

```json
{"name": "Opening tips", "model": "claude-opus-5-6"}
```

```json
{"name": "Game analysis", "model": {"id": "claude-opus-5-6", "effort": "high"}}
```

`effort` accepts `low`, `medium`, `high`, `xhigh` or `max`. `speed` selects fast mode on a model that has it, as in `{"id": "claude-opus-5-5", "speed": "fast"}`. `inference_geo` accepts `"us"` or `"global"` and pins the geography serving model requests; setting it on a model without geographic pinning support returns a 400.